A developer building an internal help-desk bot in Java already calls Claude and now wants to work with MCP from the bot's own code. He searches the library he installed for ready-made helpers, finds none, and considers writing the glue himself.

The Anthropic Java SDK does offer client-side MCP helpers, but they live in a separate add-on artifact named `anthropic-java-mcp`, under the group `com.anthropic`. An add-on is an extra dependency that sits next to the main `anthropic-java` artifact. With Gradle, the help-desk bot declares both:

```kotlin
implementation("com.anthropic:anthropic-java:3.27.0")
implementation("com.anthropic:anthropic-java-mcp:3.27.0")
```

The first line stays because it supplies `AnthropicOkHttpClient`, and the second brings in the MCP helpers. Both are pinned to `3.27.0`, since an add-on and the main artifact use the same version. A Maven build does the equivalent with two `<dependency>` entries.